# Reading a request log from the SDK message thread helper

Message threads (beta) keep a Claude API conversation on the server for a short time, so later requests carry only new messages. The log below comes from a Python agent on `claude-opus-5-6` that uses the SDK thread helper with server-side fallback, which works with threads on the Claude API. Every threaded request carries the `message-threads-2026-08-12` beta header, which the helper adds.

| Turn | `thread.type` | Request body | Outcome |
| --- | --- | --- | --- |
| 1 | `create` | Full conversation, `system`, `tools` | Requested model answers |
| 2 | `continue` | New messages only | Requested model answers |
| 3 | `continue`, then `create` | New messages, then everything | `thread_not_found`, then success |
| 4 | `continue` | New messages only | Fallback model answers |
| 5 | `create` | Everything | Fallback model answers |
| 6 | `create` | Everything | Requested model answers |
| 7 | `continue` | New messages only | Requested model answers |

**Turns 1 and 2** are the normal pattern. The continue request omits `system` and `tools`.

**Turn 3** is a replay: the helper resends the whole conversation once in a new create request. The codes `thread_already_continued` and `thread_continue_in_flight` trigger the same reaction.

**Turn 5** has no failed attempt before it. The turn 4 response had a `fallback_message` entry in `usage.iterations`, so the helper kept that response and went directly to a create request with the developer's `model` and `fallbacks` unchanged.

**Turns 6 and 7** show the cost and the recovery. The API stores no turn that a fallback model wrote, so full uploads repeat until the requested model answers. To stay on the fallback model, start a new thread from `thread.params` with that `model` and no `fallbacks`.

In turns 3, 5 and 6, the resent earlier turns lose their `cache_control` breakpoints. The newest messages, `system`, `tools` and the top-level `cache_control` are sent unchanged.